The owner of an online candle shop has just linked Shopify and asks where each piece of store data will show up in his business report. He cares about two things: how sales are going and what could go wrong.

In Anthropic's Small Business plugin, the business-pulse skill sorts four Shopify pulls into two sections of its report, which is called the pulse:

- Orders and revenue, for today and the trailing 7 days, feed Revenue & Sales.
- Fulfillment status feeds the Watch List.
- Refunds and returns feed the Watch List.
- Low-stock alerts on moving products feed the Watch List.

He reads Revenue & Sales for order volume and the Watch List for unshipped orders, returned goods and products running short. The skill says that for a commerce business, Shopify data is the difference between a pulse that describes their day and one that doesn't.